**Handover letter: the ticket-routing agent that still runs Claude Sonnet 4**

You're inheriting a tool-calling agent whose requests set thinking type `"enabled"` with a fixed `budget_tokens`. This is extended thinking, and its fields appear in the API reference as `thinking_config_enabled` on `messages`. The setting is deprecated and intended for earlier models that lack adaptive thinking.

We kept it because Claude Sonnet 4 has no other thinking type. The same is true of Claude Sonnet 4.5, Claude Opus 4.1 and Claude Opus 4, wherever a platform still serves them. Check the model deprecations page for their status.

Please leave `interleaved-thinking-2025-05-14` in place while we stay on this model. Extended thinking happens between tool calls only when that beta is present, and all four of those models honor it.

When you change models, treat the beta and the thinking type differently. The beta is forgiving: the Claude API, Amazon Bedrock (`bedrock-mantle`), Claude Platform on AWS, and Claude Models on Google Cloud in both the Anthropic managed and Google managed forms accept it on any model and ignore it where it does nothing. On Amazon Bedrock (`bedrock-runtime`), it travels in the `anthropic_beta` array of the request body.

The thinking type isn't forgiving. A model that doesn't support extended thinking returns a 400 error for `"enabled"`. On such a model, replace `budget_tokens` with adaptive thinking and effort, which is the migration path. The beta can go at that point, because it has no effect on those models and adaptive thinking interleaves there without one.